A developer at a small accounting firm has been reading the main instructions of Anthropic's PDF skill and needs something they do not cover: longer examples and more libraries, including some for JavaScript. She wants to know where else to look.

The place is `skills/pdf/REFERENCE.md` in the anthropics/skills repository on GitHub. Skills are folders of instructions, scripts and resources that Claude loads dynamically for specialized tasks, and this file belongs to the PDF skill. It is titled "PDF Processing Advanced Reference" and holds advanced PDF processing features, detailed examples and additional libraries not covered in the main skill instructions.

For Python it covers pypdfium2, with examples of rendering pages to images and extracting text. For JavaScript it covers pdf-lib, which creates and modifies PDF documents, and pdfjs-dist, which renders PDFs in the browser.